**Display improvements in the VS Code new look, Claude Code 2.1.334**

The "new look" of Claude Code's VS Code extension received several display improvements in release 2.1.334. In tool rows, JSON lists of records show as tables. Findings from the `/code-review` command get a row each, with a file link. Older models fold under "More models" in lists. For background work, a Show output link opens the live output and Stop.